Players of a text adventure game watch narration from Claude Fable 5.1 appear live. Occasionally a safety classifier refuses partway through and a different model continues. The developer is considering holding back all text until the reply finishes, so that players never see an unexplained switch.

Buffering isn't necessary. With server-side fallback, the Claude API beta that retries a refused request on another model (header `server-side-fallback-2026-07-01`, request field `fallbacks`), a streaming application can do three things. It can display text on arrival, flag the spot where another model takes over, and find out which model answered. The game could draw a divider at the switch and log the answering model.

If the game later requests structured outputs, a mid-stream refusal can leave unfinished JSON ahead of the `fallback` block. In that case the code should read the last `text` block.